A backend developer named Tomasz plans to move a small Python library to TypeScript. His tests reach into private modules, so they cannot survive the move, and he wonders how anyone proves such a port correct.

Run 1 of the Claude Code Migration Kit met the same problem. On 2026-06-10, in a sandbox, it ported toml 0.10.2 from Python to TypeScript. The library is on PyPI under the MIT license, with 5 files, 1,425 lines and zero dependencies. Its Python test suite imports internals, so in the words of the kit's run notes it "dies with the language." Step 6 therefore took the parity-referee path, as the feasibility calls had predicted. A parity referee runs the same scenarios through the live original and the port and compares their outputs, so it does not depend on the old tests.